**Is the ZDR answer for Managed Agents a flat no?**

*A comparison chart marked Claude Managed Agents as never eligible for zero data retention. Is that the whole story?*

It misses one exception. The Managed Agents endpoints `/v1/agents`, `/v1/sessions`, and `/v1/environments` (beta, header `managed-agents-2026-04-01`) are not eligible for zero data retention (ZDR), except for self-hosted Managed Agents under Legacy ZDR. Both parts of that exception matter: the agents are self-hosted, and the arrangement is Legacy ZDR.

Sessions are stateful resources. A session's transcript persists until you delete it. Features built on sessions, such as event deltas for previewing response text live, carry the same ZDR status, even though the preview events themselves are never persisted.